**Briefing: 42Crunch API Security Testing for Claude Code**

*What it is.* 42Crunch API Security Testing is a plugin listed in the Claude marketplace on claude.com. It automates API security directly in Claude Code, and its stated aim is to catch API security issues during development.

*What it does.* The marketplace listing names three capabilities:

- **Auditing.** The plugin automatically audits OpenAPI specs.
- **Detection.** It detects vulnerabilities aligned with OWASP API Security risks, and the listing names BOLA and BFLA as two risks included in that coverage.
- **Fixing.** It applies fixes that the listing describes as AI-powered.

*How the work is organized.* The plugin is designed for AI-assisted development workflows. Its checks are arranged as a loop, written in the listing as audit->scan->remediate->validate, and the listing calls what this loop provides "continuous guardrails." The same four verbs appear in the plugin's one-line summary: "Catch API security issues during development: audit, scan, remediate, validate with AI guardrails in Claude Code."

*The claimed outcome.* According to the listing, the loop ensures that APIs meet enterprise security standards before deployment. That statement is the listing's own description of the plugin. It places the plugin's work ahead of release, in the period when an API is still being developed.